**Two GKE version numbers that govern Managed Agents sandboxes**

1.35.2-gke.1269000 and 1.36.3-gke.1767000 are the thresholds to know when self-hosting Claude Managed Agents on Google Kubernetes Engine (GKE). The first is the oldest version on which sandbox support can be set up. The second marks where installs stop using the `v1alpha1` API; below it, sandboxes can break when GKE upgrades the cluster automatically. Moving to a newer minor version is one-way, so a team installing release 0.16.0 remains on 1.35 with automatic upgrades held. Both numbers belong to the GKE Agent Sandbox add-on, which provides the Agent Sandbox controller on GKE.